**Long links and option values in a mod's interface**

A link address of more than 2,048 characters can't go into a Claude Code mod's interface: as the `href` of a `Link`, it makes the hook that returned it fail. A looser bound of 10,000 characters has the same effect for four other values, namely `module` on a `Client`, `value` on a `Select` option, and `language` or `path` on a `Code`. The hook in question is `ui.render`, which returns the tree of elements.